Among Claude API cost strategies, prompt caching is the one for context that many requests have in common. A typical shape is roughly 50KB of document text in the `system` prompt paired with a brief user message like "Summarize the key points". The first request is billed at full cost, and later ones pay less for the cached portion. This TypeScript SDK request has that shape:

```typescript
const response = await client.messages.create({
  model: "claude-opus-5-6",
  max_tokens: 16000,
  cache_control: { type: "ephemeral" },
  system: largeDocumentText, // e.g., 50KB of context
  messages: [{ role: "user", content: "Summarize the key points" }],
});
```